Before a product launch, an operations analyst at a delivery company wants one screen of graphs, grouped under headings, plus a warning tied to one of those graphs. Renaud keeps his telemetry in Better Stack and asks whether Claude can help assemble this.

Building dashboards in natural language is one of the abilities that the Better Stack plugin for Claude advertises on its marketplace listing. Two groups of listed tools are relevant.

Dashboard and chart tools include `create_dashboard`, `add_dashboard_section`, `add_chart_to_dashboard`, `chart` and `chart_building_help`.

Chart alert tools include `chart_alert`, `chart_alerts`, `chart_alert_help` and `create_chart_alert`.

Judging by the names, Renaud's screen, headings and graphs correspond to the first three dashboard tools, and his warning corresponds to `create_chart_alert`. Each group also has one help tool: `chart_building_help` for charts and `chart_alert_help` for chart alerts.